**Q: What did the as-tool run of the support-desk example in single-agent-loop-kit use to score its change?**

It used task completion on `evals/golden.jsonl`, run with `evals/run_eval.py`. The run's plan in `anthropics/single-agent-loop-kit` (`examples/support-desk/example-run/as-tool/plan/PLAN.md`, audit date 2026-10-09) made that the main metric because the person running the session asked to reuse the eval already in the example. At the time, the eval sent 17 tasks end to end through `app.new_conversation`. Each task was graded on the backend's action log and on what the customer was told. Tags marked each subagent's slice of the tasks, and t13 to t17 served as break checks. The eval has since grown to nineteen tasks, but this run is scored on the seventeen.